**Q: `username` or `userName` in Zoom's React Native Video SDK?**

Use whichever spelling the type definitions of your installed wrapper version declare. The partner-built Zoom plugin for Claude, in the anthropics/knowledge-work-plugins repository, flags this naming mismatch in its React Native Video SDK troubleshooting notes. According to those notes, some samples and docs write `username` in all lowercase, while current typed wrappers often write `userName` with a capital N. The notes say "often" rather than "always," so neither spelling is given as a universal rule. Their recommended action is to normalize your code to the exact type definitions of the wrapper version that you have installed.